Shorter diligence cycles and better coverage are what Anthropic says Claude can bring to lawyers who track closing checklists, draft offering documents and confidential information memoranda (CIMs), and analyze comparable transactions. Preparing pitch books, performing competitive analysis, and reviewing M&A diligence documents with summary memos belong to the same set. Anthropic's guide "Claude for the legal industry" groups these illustrative tasks under transactional review, for transactional practices.